Before pairing a Claude model with an Anthropic-provided tool, confirm compatibility for the specific version, since model support is not uniform across tools or their versions; for web search or code execution, your code can ask the Models API. Existing integrations keep working after a release, because earlier versions stay available. Each release, prompted by altered behavior, schema or model support, is marked by a new `_YYYYMMDD` suffix in the tool's `type`.